**Phished (Claude Marketplace connector)**

Phished is a connector listed in the Claude Marketplace on claude.com, at https://claude.com/marketplace/plugins/phished-connector. Its listing sums it up in one line: "Phished's entire ZIR app at your fingertips directly in Claude." The listing has an "Add to Claude" link and names the tools that the connector gives Claude for working with a user's Phished tenant, such as `create-recipient` and `delete-department`.